**Q: During MCP step-up auth, the server's challenge names only one new scope. Do I request just that one?**

No, request it together with what you asked for before. The 2026-07-28 Model Context Protocol (MCP) revision clarified scope accumulation in the step-up authorization flow, where a server challenges a client for additional scopes (SEP-2350). Clients request the union of their previously requested scopes and the newly challenged scopes. Servers are not required to include previously granted scopes in a challenge, so a challenge listing only the new scope is valid. If your client earlier requested scope A and is now challenged for scope B, its next request asks for both A and B.